**Which field tells a Go tail loop that it can quit following a Claude Managed Agents session, versus the agent just waiting on me?**

Read `event.StopReason.Type` on the `anthropic.BetaManagedAgentsSessionStatusIdleEvent`. The value `"requires_action"` means the session is waiting on you, so keep streaming. Each paused tool call gets its answer at its own event, not in the idle case. Any other value ends the loop.

```go
tail:
for stream.Next() {
    switch event := stream.Current().AsAny().(type) {
    case anthropic.BetaManagedAgentsSessionStatusIdleEvent:
        if event.StopReason.Type != "requires_action" {
            break tail
        }
    }
}
if err := stream.Err(); err != nil {
    panic(err)
}
```

The `tail:` label lets `break tail` leave the `for` loop from inside the `switch`. Here `stream` comes from `client.Beta.Sessions.Events.StreamEvents` in the SDK's beta namespace.